**Q: Some Claude for M365 span attributes are labeled "content" and others "managed settings document only". What do those labels tell me about what my collector gets?**

The *content* mark means the OpenTelemetry attribute carries user-generated data. On the `agent.query` span, the root of each user turn, `user.message` (the prompt) and `document.url` (the open Office document's URL) have this mark.

The *managed settings document only* mark sets two conditions. The collector must be delivered by an administrator-managed settings document, such as the one Claude for Government delivers, and the administrator must have selected that attribute's category. A collector set in the Claude admin console, a manifest, an ID token claim, or a bootstrap response does not receive those attributes.